Anthropic's ZDR setting, short for zero data retention, belongs to an individual organization and not to the account above it. A newly created organization does not inherit ZDR, even when another organization under the same account already has it. The Anthropic account team must enable ZDR separately for every new organization, and this includes organizations that will be used with Claude Code.